**Q: I've been assuming that whatever our firm puts into Claude on an Enterprise plan gets used to train Anthropic's models by default. Is that so, and what certifications does Anthropic have?**

That assumption is mistaken. On Team and Enterprise plans, Anthropic does not train its models on customer data by default. Note the two conditions in that statement: it names the Team and Enterprise plans specifically, and it describes the default. On certifications, Anthropic holds SOC 2 Type II and ISO 27001 certification, both listed on its Claude for Financial Services page, which also notes that Anthropic holds other certifications besides SOC 2 Type II.